**Choosing a solo surface by the kind of task**

Start from what the task needs. Standing work, such as a weekly digest, or a scratch thread that a colleague may eventually take over or want to see, belongs in your own Slack channel with Claude Tag (Claude in Slack). A personal task that depends on your own connections goes in a one-to-one DM with Claude instead. Choose the DM as well when the data involved shouldn't pass through a connection shared at the channel level.